On Tuesday a procurement agent scored higher than on Monday, and the engineer who rewrote its prompt was pleased. Then a colleague mentioned that she had deleted two mislabeled test cases that morning and added five new ones. Neither could say what had caused the jump.

Anthropic's forward deployed engineering (FDE) playbook, published in December 2026, addresses this under the rule "Version and lock the set." Teams should hillclimb, meaning iteratively refine the agent's instructions against the evals, on a frozen version of the eval set, and new cases go into the next version. Sometimes a case turns out to be wrong and must be removed or corrected, especially when the set is small. The playbook says to account for that before comparing two runs, so that a score change reflects the agent's performance and not a change in the eval set.